**Independent Safety Monitor (ISM): how the monitoring is done**

The Independent Safety Monitor (ISM), a physician, nurse or other individual with relevant expertise, carries out safety monitoring by reviewing adverse events immediately after they occur or are reported. Follow-up continues through resolution of the event. When making recommendations on the safe continuation of the study, the ISM evaluates both individual and cumulative participant data. These duties are set out in the protocol template included with the clinical-trial-protocol skill in Anthropic's anthropics/healthcare GitHub repository.